A smoke-test script for a library's catalog assistant keeps knocking on port 8080 and getting no answer. Its author guessed the port, and now needs to know where the self-hosted Claude Managed Agents server actually accepts connections.

That address is the `server.addr` setting, whose default is `127.0.0.1:8400`. She can aim the script at port 8400, or change the address in the server's YAML settings file, where each dot in a key is one level of nesting:

```yaml
server:
  addr: "0.0.0.0:8400"
```

The matching environment variable is `CMA_SERVER__ADDR`, and a variable overrides the file. After an edit to the file, the servers need a restart. The startup log shows the settings she set and where each value came from, for example `server.addr=0.0.0.0:8400 (file)`.